In the anthropics/healthcare repository, the clinical-trial-protocol skill's example abbreviation list covers statistics and study design. ANCOVA is Analysis of Covariance and MMRM is Mixed Model for Repeated Measures. ITT means Intent-to-Treat and PP means Per-Protocol. HR, OR, CI and SD stand for Hazard Ratio, Odds Ratio, Confidence Interval and Standard Deviation. RCT is Randomized Controlled Trial, PRO is Patient-Reported Outcome and SoA is Schedule of Activities. Anthropic's skill presents these as examples, and Claude must build the complete list for each specific protocol.